# From Requirements to Fields: Planning a Managed Agent in Go

A product owner hands over four requirements for an assistant built on Claude Managed Agents (beta). Each one maps to a field in one of two Go SDK structs. `anthropic.BetaAgentNewParams` defines the persistent agent with `Name`, `Model`, `MCPServers` and `Tools`. `anthropic.BetaSessionNewParams` starts a session on that agent with `Agent`, `EnvironmentID`, `VaultIDs` and `AsyncTools`.

**"Run it on claude-opus-5-6."** This belongs to the agent. `Model` expects a struct, and the model name goes in `ID`:

```go
Model: anthropic.BetaManagedAgentsModelConfigParams{ID: "claude-opus-5-6"},
```

**"Use the auto permission policy by default."** The setting lives in `Tools`, inside `anthropic.BetaManagedAgentsAgentToolset20260401Params`, the struct for the agent toolset. It takes three levels of nesting:

```go
DefaultConfig: anthropic.BetaManagedAgentsAgentToolsetDefaultConfigParams{
    PermissionPolicy: anthropic.BetaManagedAgentsAgentToolsetDefaultConfigParamsPermissionPolicyUnion{
        OfAuto: &anthropic.BetaManagedAgentsAutoPolicyParam{},
    },
},
```

**"Keep the agent toolset, but drop web fetch and web search."** The same toolset struct handles this through `Configs`, with a separate entry for each of the two tools:

```go
Configs: []anthropic.BetaManagedAgentsAgentToolConfigParamsUnion{
    {OfWebFetch: &anthropic.BetaManagedAgentsWebFetchToolConfigParams{Enabled: anthropic.Bool(false)}},
    {OfWebSearch: &anthropic.BetaManagedAgentsWebSearchToolConfigParams{Enabled: anthropic.Bool(false)}},
},
```

**"Turn on async tools."** Only this requirement lands in the call to `client.Beta.Sessions.New`. Selecting `OfEnabled` is sufficient, and the struct it points to needs no fields:

```go
AsyncTools: anthropic.BetaManagedAgentsSessionAsyncToolsParamsUnion{
    OfEnabled: &anthropic.BetaManagedAgentsSessionAsyncToolsEnabledParams{},
},
```

The first three answers go into setup code, since the agent is created once and `client.Beta.Agents.New` does not belong in the request path. One exception softens the split: a session can override the agent's model, system prompt and tools for itself alone with the `agent_with_overrides` form of `agent`.